**Can I send `page=2` to jump ahead when listing Claude Managed Agents sessions, and is there a separate parameter for going backward?**

`page` takes a cursor from a response, not a page number, and the same parameter serves both directions. For Claude Managed Agents (beta), pass the `next_page` value from a `GET /v1/sessions` response as `page` to move forward, or the `prev_page` value as `page` to move back. Both cursors are opaque, so send them exactly as received. A `null` marks each end: `next_page` is `null` when no more results remain, and `prev_page` is `null` on the first page. A cursor also encodes its request's `order`, and using it with a different `order` returns a 400 error.